**Sending beta headers when listing or retrieving Claude models**

To attach a beta header to a Models request in an SDK built for Claude API version `2026-10-21`, make the call through the beta namespace. That is `$client->beta->models` in PHP, `client.beta().models()` in Java, `client.Beta.Models` in Go and C#, and `client.beta.models` in Python, TypeScript, and Ruby. The methods there are the same ones you called before. The move is needed because the non-beta versions dropped `betas` (`Betas` for Go and C#, `.addBeta()` for Java).

```python
page = client.beta.models.list(betas=[beta])
```